**A coworker tweaked our agent's prompt in the Claude Console, and now `ant apply` ends with "refusing to apply". I want the repo version to win. How?**

Pass `--force`:

```bash
ant apply --force
```

`ant apply` blocks a plan when a resource was changed, archived or deleted outside your files. The plan ends with `This plan cannot be applied:` and the reason. With `--force`, the command goes ahead, overwriting the outside edit or creating a replacement resource.

Check first that nobody made other changes you want to keep, because the flag overwrites those as well. Pausing or unpausing a deployment also counts as an outside edit, including an automatic pause after a failed run. `--force` clears that refusal but does not unpause the deployment.